A skill or plugin that is blocked after upload in a Claude Enterprise organization, with a banner stating exactly why it was flagged, was found to contain malicious content. Nobody can use it until a person in the organization who holds the right permission chooses to allow it. Among the three results of skill and plugin scanning (pass, warn, and fail), this one is fail.